**Turning on server-side conversations in a Python Claude API request**

To have the Claude API hold a conversation so that later calls send only new messages, a request needs a beta opt-in alongside its `thread` field. In Python this is the `betas` keyword argument, a list of flag names, included on each Messages request that uses a thread, not only the first. The flag for this feature, message threads, is `message-threads-2026-08-12`. The arguments for a thread-creating call look like this:

```python
request = {
    "betas": ["message-threads-2026-08-12"],
    "system": system,
    "messages": history,
    "thread": {"type": "create"},
}
```